**Design note: shutting down self-hosted workers**

Our deployment runs two kinds of worker for Claude Managed Agents self-hosted environments, where a worker is the process that claims sessions and executes their tools on our hosts. Our supervisor stops processes with SIGTERM, and developers press Ctrl-C, which sends SIGINT. Both workers must respond to both signals.

**CLI workers.** `ant beta:worker poll` needs no extra code. On either signal it finishes draining in-flight work and then makes a clean exit. Its unit file sets `ANTHROPIC_ENVIRONMENT_ID` and `ANTHROPIC_ENVIRONMENT_KEY`, which the flags fall back to, and an operator can override the key with `--environment-key`. We pass `--workdir /workspace` explicitly because the default is `.`, and that directory is where tool calls are sandboxed. `--max-idle` remains at its `60s` default, and we leave `--log-format` and `--unrestricted-paths` unset.

**TypeScript workers.** `EnvironmentWorker.run()` loops until cancelled, so we wire the signals to an `AbortController`:

```typescript
import Anthropic from "@anthropic-ai/sdk";
import { EnvironmentWorker } from "@anthropic-ai/sdk/helpers/beta/environments";

const environmentId = process.env.ANTHROPIC_ENVIRONMENT_ID!;
const environmentKey = process.env.ANTHROPIC_ENVIRONMENT_KEY!;

const ctrl = new AbortController();
process.once("SIGINT", () => ctrl.abort());
process.once("SIGTERM", () => ctrl.abort());

const worker = new EnvironmentWorker({
  client: new Anthropic({ authToken: environmentKey }),
  environmentId,
  environmentKey,
  workdir: "/workspace",
  signal: ctrl.signal
});
await worker.run();
```

The handlers reach the worker only through the `signal` option, so reviewers should confirm that `ctrl.signal` is passed. The client authenticates with the environment key as `authToken`. Both worker types read the same two environment variables, which lets them share one configuration file.